# Glossary: session features in Claude Code, January 2026

Several features have "session" in their name or purpose but apply on different surfaces. Each entry gives the audience and the release.

**`${CLAUDE_SESSION_ID}`** is a string substitution for skills. Claude Code 2.1.9 (January 16, 2026) added it so that a skill could access the current session ID.

**Session URL attribution** concerns web sessions. Version 2.1.9 started adding the session URL to commits and PRs created from them. That release separately brought Ctrl+G external editor support to the "Other" input field of AskUserQuestion.

**Remote session resume** is a VS Code feature for OAuth users. With version 2.1.16 (January 22, 2026), they could open the Sessions dialog, browse remote Claude sessions and resume one. Native plugin management reached VS Code in that version too, following the plugin install counts and the install-time trust warning of 2.1.10 (January 17, 2026).

**Forking and rewind** were enabled in VS Code for all users by version 2.1.19 (January 23, 2026).

**`SDKUserMessageReplay`** is an event in Claude Code's SDK. Version 2.1.19 added replay of `queued_command` attachment messages as events of this type, applying when `replayUserMessages` is enabled.

The audiences differ: skill authors use the substitution, people working in web sessions see the URL on their commits and PRs, VS Code users work with the Sessions dialog, forking and rewind, and SDK developers handle the replay event.